**Q: I'm new to Claude for Financial Advisors and saw the phrase "fan out, then dedupe" in the `/pre-meeting` skill. What does it mean?**

It describes how the skill tells Claude to gather meeting notes from the meeting-intelligence tool (for example Zocks). Fanning out takes three steps: resolve the household's contacts, list their past meetings, then pull AI results and summaries for each meeting. Deduping means collapsing those results into one current picture instead of listing each copy. The skill's reason is that per-meeting extractions repeat near-duplicate household and financial detail across meetings, and a long-standing household can return dozens of results and summaries.